**Helm removes whatever a release created, so running sandboxes go away with the `cma-sandboxes` release. Or am I wrong?**

You're wrong about this chart, and the mistake is risky. With `cma-sandboxes`, Anthropic's Helm chart for self-hosted Claude Managed Agents (beta), `helm uninstall` on its own deletes the chart's network policies. The sessions' sandboxes keep running, and they no longer have those policies around them.

Do two things before you uninstall: stop the dispatcher, which is the component that starts a pod for each session, and delete the sandboxes. The order matters, so take it from the Removal section of the chart's install guide on GitHub.